The five patterns in Anthropic's April 10, 2026 post on multi-agent coordination are generator-verifier, orchestrator-subagent, agent teams, message bus and shared state. Each describes a way for several agents to work together on a problem. The post does not treat them as options from which a team must pick exactly one. It says that production systems often combine patterns, and it describes them in these words: "These patterns are building blocks, not mutually exclusive choices."